**Auditing, relabeling, and updating key status by script**

Looking up the API keys in a Claude Console organization, giving one a more meaningful name, and setting a key to a different status are all tasks you can automate. Those three actions are also the full extent of what is possible: reading, renaming, and status changes on keys someone has already made in the Console. The tool that performs them is the Admin API.